**Q: I've interviewed plenty of clients about their workflows, so I'm curious: which questions does Anthropic's `build-agent` skill consider most productive when an owner describes a task?**

The capture guide in the `build-agent` skill, part of Anthropic's Small Business plugin, lists five questions as the ones that produce the most useful answers:

1. "What did you open first?"
2. "Where did that number come from?"
3. "What would make you stop and think here?"
4. "What went wrong the last time this went badly?"
5. "What would you never want this to do on its own?"

They belong to the case where the owner has not just walked through the task in the conversation, and Claude asks about the last time the owner did it. The guide says the final two matter most.